**`error` and `error_description` go missing for oversized parameters**

`error` and `error_description`, the usual JSON fields of a Claude Platform OAuth (beta) refusal, are not what an overlong parameter produces. At the revocation endpoint you get a status-only `400`, which means correct the request and don't retry it. At the pushed authorization request (PAR) and token endpoints the reply uses another format that might not be JSON. Those two endpoints use that other format for an unknown `grant_type`, for rate limiting, and during an outage as well.